**Q: Looking through the Claude Platform Organization API, I get the impression that reading and changing Compliance Settings both use one URL, just with different HTTP methods. Is that right?**

Yes, both operations share the path `/v1/organizations/compliance_settings`, and the method decides what happens:

```
GET /v1/organizations/compliance_settings
POST /v1/organizations/compliance_settings
```

The `GET` request is Get Compliance Settings, which retrieves your organization's Compliance Settings. Sending `POST` to the same path is Update Compliance Settings, which updates them. Neither path contains an ID placeholder to fill in.